**Handling a request for a new connector or extension**

Suppose an employee at a company on Claude Enterprise asks to use a connector or extension that has not been approved yet. The request should go through the IT governance process that the company normally uses. The connectors and extensions that do have approval are kept on a list that administrators maintain over time. That list is the allowlist of approved connectors and extensions, which Anthropic counts among the governance practices for a growing deployment.